**Q: I keep writing try/retry loops for when Claude Fable 5 blocks a request. Can the API just hand it to Opus 4.8 for me? I'm on the Python SDK.**

Yes. Server-side fallback, a beta feature on the Claude API and Claude Platform on AWS, handles it in a single call. List the fallback model in `fallbacks` and send the beta header:

```python
from anthropic import Anthropic

client = Anthropic()
messages = [{"role": "user", "content": "Hello, world"}]
response = client.beta.messages.create(
    model="claude-fable-5",
    max_tokens=1024,
    messages=messages,
    betas=["server-side-fallback-2026-06-01"],
    fallbacks=[{"model": "claude-opus-4-8"}],
)
```

When Fable 5's safety classifiers block the turn, the API retries it on Opus 4.8 without a second request from you. A `stop_reason` of `"refusal"` then means the whole chain refused. One exception: if Opus 4.8 is rate-limited or overloaded, you also get a refusal, and `stop_details.recommended_model` names the model to retry directly.